**The signed-in Office account on Windows and Claude add-in storage**

On Windows, the account that Office is signed into affects which data the Claude Office add-in sees. Signing Office into a different account points the add-in at a different profile path, and a different profile path means a different storage bucket for chat history and other add-in data. Anthropic's `claude-for-msft-365-install` plugin describes this change as reversible: signing back into the original account returns the add-in to the original bucket.